After upgrading a ticket-triage service, an operations engineer named Tomasz notices an unfamiliar warning in the logs around shutdown. The service uses the Claude Agent SDK for Python, which works through a CLI, and he wants to know whether the line deserves attention.

The warning is deliberate. Version 0.2.194 of the Claude Agent SDK for Python began logging a warning whenever the SDK has to stop a CLI that is still running. The same release noted that background work started by Claude could be silently lost on `disconnect()`, and it added the `wait_for_background_agents` option, which makes `receive_response()` keep reading after a `ResultMessage` while background sub-agents are still running and yield their results as they finish. When Tomasz sees the warning, he knows the CLI was still running when it was stopped. If the triage agent uses background sub-agents, enabling that option lets their results come through.